**Keeping a themes brief next to its transcripts**

For traceability, a call themes brief should sit beside the transcripts it was drawn from. Claude Cowork achieves this when inputs and output share one location: the user drags transcript exports, an earlier brief and any theme taxonomy into a folder on their machine, then points Cowork there. The full quarter is read in a single pass without moving the files, and the brief is written back alongside them. This location is called the working folder.